# Troubleshooting: my model isn't listed for compaction with preserved thinking on my platform

Compaction with preserved thinking is the beta Messages API feature that lets thinking blocks stay valid in turns kept after an API-written summary. A model being supported on one platform does not mean it is supported on another. These are the common gaps and the ways around them.

**I'm on Microsoft Foundry and can't find Claude Fable 5.2.** Check which hosting you use. Foundry hosted on Azure supports only Claude Opus 5.5, Claude Sonnet 5.6, Claude Sonnet 5.5 and Claude Haiku 5.5. It lists no Fable model, no Mythos model, and not Claude Opus 5.6. Foundry hosted on Anthropic has the same nine models as the Claude API, as does Claude Models on Google Cloud (Google managed): Claude Fable 5.2, Mythos 5.2, Fable 5.1, Mythos 5.1, Opus 5.6, Opus 5.5, Sonnet 5.6, Sonnet 5.5 and Haiku 5.5.

**I want Claude Mythos 5.2 or Claude Mythos 5.1.** Three platforms carry them for this feature: the Claude API, Google-managed Claude Models on Google Cloud, and Anthropic-hosted Foundry. Amazon Bedrock, Claude Platform on AWS and Azure-hosted Foundry do not list either version.

**I'm on Amazon Bedrock and want Claude Opus 5.6.** Bedrock does not list it, nor Claude Sonnet 5.6 or Claude Fable 5.2. Claude Platform on AWS does support those three, along with Claude Fable 5.1, Claude Opus 5.5, Claude Sonnet 5.5 and Claude Haiku 5.5, for seven in total.

**My model and platform are both listed.** Confirm that the request carries the required `compact-2026-09-04` beta header.